**Back in the Claude 3 generation, which model was the pick for high-volume work like sales forecasting?**

Claude 3 Sonnet. A reference answer in the evaluation set of the Claude Cookbook's Retrieval Augmented Generation guide, published July 2, 2024, identified Claude 3 Sonnet as offering the best balance of intelligence and speed for high-throughput tasks. The examples it gave were sales forecasting and targeted marketing. Note the wording: the claim was about the balance between the two qualities, and it did not rank Claude 3 Sonnet first on intelligence alone or on speed alone. The statement also dates from 2024 and applies to the Claude 3 models, so it should not be read as a recommendation among later Claude models.